When the same number shows up on more than one tab of a three-statement workbook, it should be a link and not a second typed copy. A schedule's total should likewise agree with its matching line item on the main statements, and the period labels should line up from tab to tab. Confirming these three points is how cross-tab linkages are validated under 3-statement-model, the skill Anthropic provides for Claude in the model-builder plugin of anthropics/financial-services.